`max_uses` and `max_tokens` are both optional caps on the Claude API advisor tool (beta), but they measure different things over different spans. `max_uses` counts how many times the advisor model is consulted in one request. `max_tokens` bounds the advisor's total output, thinking plus text, in each call. The definition below allows four consultations per request and 2000 output tokens per call:

```json
{
  "type": "advisor_20260301",
  "name": "advisor",
  "model": "claude-opus-5-5",
  "max_uses": 4,
  "max_tokens": 2000
}
```